Two conditions put a Claude Managed Agents tool call on hold for the client: the permission is `always_ask`, or it is `auto` and no determination was reached. Code that uses `auto` therefore still has to be ready to answer. In both cases the signal is on the tool-use event itself, whose evaluated permission in the Anthropic Java SDK (beta namespace) is `BetaManagedAgentsAgentEvaluatedPermission.ASK`.

```java
var call = event.asAgentToolUse();
if (call.evaluatedPermission().equals(Optional.of(BetaManagedAgentsAgentEvaluatedPermission.ASK))) {
    System.out.println("Waiting for a decision on " + call.name());
}
```